A mobile developer maintains a Claude Code plugin that her team installs from a marketplace she runs, a JSON catalog listing plugins and where to fetch them. She released a fix on Monday and is searching `plugin.json` for a switch that would make everyone's copy refresh on its own.

The control she is after is called auto-update, and it sits with her users. Auto-update is a setting each user has per marketplace; when it applies, Claude Code fetches new plugin versions from that marketplace in the background. Because it is per marketplace, it concerns the catalog a plugin came from.

For an author's own marketplace, automatic updates are off, so her teammates update with `claude plugin update`. Plugins in Anthropic's directory do update automatically, once the pushed version is published.